**So I've got people in a session with the Zoom Video SDK on Windows, and now I'd like to message everyone, send my app's commands around and show my screen. Where do I find those?**

Each of the three has its own object on the root SDK. Chat to all participants goes through the chat helper's `sendChatToAll(msg)`. Commands use the command channel's `sendCommandToAll(cmd)`. Your own screen share is controlled by the share helper: `startShareScreen(monitorId)` begins it and `stopShare()` ends it. The Zoom plugin's singleton hierarchy guide lists these navigation paths:

```cpp
sdk->getChatHelper()->sendChatToAll(msg);
sdk->getCmdChannel()->sendCommandToAll(cmd);
sdk->getShareHelper()->startShareScreen(monitorId);
sdk->getShareHelper()->stopShare();
```